# Test plan: importing transcripts as few-shot history

Our importer converts transcripts from an older helpdesk tool into `messages` for the Claude Messages API. Some operator notes in those transcripts were meant for one reply, and the importer maps them to turn-scoped system messages (`clear_at: "next_user_message"`, beta header `mid-conversation-system-clear-at-2026-08-21`). Such a message renders only while no user message comes after it.

**Case 1: a buried note.**

```json
[
  { "role": "user", "content": "My invoice total looks wrong." },
  { "role": "system", "clear_at": "next_user_message", "content": "Ask for the invoice number first." },
  { "role": "assistant", "content": [{ "type": "text", "text": "Which invoice number is it?" }] },
  { "role": "user", "content": "It is 4471." }
]
```

The model never receives this note, because an assistant turn and a user message already follow it. Expected importer behavior: unset `clear_at` so that the note renders on every request, or leave the note out.

**Case 2: a note between two customer messages.** Clearing does not lift the placement rules. Without an `assistant` turn between the note and the next `user` message, the API returns a 400 error. Expected: the importer rejects this order.

**Case 3: the field on the wrong role.** On a user or assistant message the API answers `clear_at is only permitted on role 'system' messages`. Expected: the importer never emits it there.

**Case 4: a made-up value.** A value such as `"next_turn"` fails with `Input should be 'next_user_message' or 'never'`. Expected: only those two values are written.

**Case 5: a real Claude conversation.** The rewrite in case 1 is permitted only for history that we author ourselves. When the input includes thinking blocks that Claude returned, every message must pass through unchanged, `clear_at` included. Expected: output identical to input.